An engineering firm's structural-calculation assistant runs on a self-hosted Claude Managed Agents server. The developer wants to fix, for one model, a token allowance for the reasoning that the server asks for.

The place for this is the model's entry in `models.settings`, the file-only map, keyed by model ID, that changes the server's built-in model catalog. Its `thinking` field names the thinking mode that the server requests, and it takes `enabled` or `adaptive`. Its `thinking_budget` field is a number of tokens, which the server sends along with `thinking: enabled`.

Since the goal is a set allowance, the developer chooses `thinking: enabled` and gives `thinking_budget` a value. If the model is already in the catalog, the fields left out of the entry keep their built-in values.